# What the Claude Agent SDK is and what it needs

The Claude Agent SDK is a library for building AI agents that work autonomously. A typical first project is an agent that reads your code, finds bugs and fixes them, with no manual intervention along the way. The SDK comes in two languages, Python and TypeScript.

Each language has its own package and its own runtime requirement:

| Language | Package | Minimum runtime |
|---|---|---|
| TypeScript | `@anthropic-ai/claude-agent-sdk` (npm) | Node.js 18.14+ |
| Python | `claude-agent-sdk` | Python 3.10+ |

Only one of the two runtimes is needed for the quickstart project, depending on the language you choose. An Anthropic account is required in both cases.

A common question is whether Claude Code has to be installed first. Usually it does not, because both the TypeScript and Python packages bundle a native Claude Code binary. Most installs therefore work with no separate Claude Code install. Some installs end up with no bundled binary, and those need an extra step.

The folder you run from matters. The SDK can be run from any folder, and by default it has access to the files in that directory and its subdirectories. The quickstart uses a fresh directory:

```bash
mkdir my-agent
cd my-agent
```

An agent started in `my-agent` can by default reach a file such as `utils.py` placed there, along with anything in folders beneath it. For your own work no special directory is needed, and an existing project folder serves equally well.